Vambe, the Chilean conversational AI startup, counted more than 1,500 businesses across Latin America as users of its Claude-powered platform, according to the Claude Platform customer case study on the company. Those businesses used the platform to automate their sales conversations on two messaging channels, WhatsApp and Instagram.